**Reinstalls and manifest swaps leave user data alone**

A user's stored data stays where it is when an admin reinstalls the add-in, swaps in a new manifest, or switches between the store listing and a sideloaded manifest. None of these actions moves or deletes it, because the add-in ID is not the storage key; the key is the origin from which the add-in is served. Anthropic's `claude-for-msft-365-install` README describes this behavior for the Claude Office add-in.